**Q: We're picking a model for a writing-heavy product, and I noticed Pressmaster went with Claude Sonnet 4.6 for most of its drafting. What was their reasoning?**

Raoul Plickat, Pressmaster's CEO, gave the reason in Anthropic's case study on the company. He said Pressmaster used Claude Sonnet 4.6 for most content generation because "it provides a strong balance between quality, speed, and cost efficiency, and it performs extremely well in creative and narrative contexts." That is Plickat's assessment from running a product that turns the thinking of founders and executives into thought leadership content. Claude Sonnet 4.6 was not the only model in use: Pressmaster gave heavier reasoning work, such as research agents and workflows combining multiple datasets, to Claude Opus 4.6.